**When I report something through the TRES Finance plugin's feedback skill, am I going to get hit with a long questionnaire?**

No. The `tres-request-skill-update` skill, part of the TRES Finance plugin for Claude Code, tells Claude in Step 3 ("Dig Deeper") to ask one or two questions at a time and to keep the exchange conversational rather than interrogative. The questions are chosen to fit the category of your feedback, such as a bug report or a feature request, and Claude is told to skip any that you have already answered. The stated goal is to collect enough detail that someone reading the feedback can understand the context and take action without having to come back with follow-up questions.